**Q: I passed `depth=0` expecting just the top level of my memory store, and got every nested file instead. Bug?**

That's the intended behavior. When listing memories in a Claude Managed Agents memory store (beta), `0` means the whole subtree below `path_prefix`, the same as leaving `depth` out. For only the immediate children, use `1`, as in this Python call:

```python
page = client.beta.memory_stores.memories.list(
    store.id,
    path_prefix="/",
    depth=1,
)
```

Those are the only accepted values. Passing `2` or any other number returns a `400` error, so `depth` can't request an arbitrary number of levels. To look further down one level at a time, repeat the call with a deeper `path_prefix`, remembering its trailing `/`.